Small-window support matters for every page that a connector's authorization server displays during sign-up with Claude (beta). Those pages might open in a small browser window or in the browser on a phone. Check that each one works at that size: the login page, the optional Continue with Claude page, any sign-up steps, and the permission screen with its client name, `redirect_uri` host, email address and allow button.